**Q: Which Vault credential type do I pick? I'm wiring up several services to Claude Managed Agents and some of them run on a self-hosted sandbox.**

Vaults, the secret store in Claude Managed Agents (beta), hold three credential types: `mcp_oauth`, `static_bearer` and `environment_variable`. Together they cover MCP authentication and API keys for CLIs and SDKs.

For a non-MCP API or a CLI that needs a secret, choose `environment_variable`. That credential is substituted at egress, meaning on the way out to the service.

Your self-hosted sandboxes, where tools execute on your own infrastructure, are a case in which `environment_variable` doesn't fit. The alternative there is a custom tool: the agent calls the tool, and the secret stays host-side with the code that carries out the call.